The `-p` flag of Claude Code, long form `--print`, runs `claude` non-interactively and needs a prompt. Supplying the flag with no prompt argument and nothing piped on stdin produces `Error: Input must be provided either through stdin or as a prompt argument when using --print`, wherever it is run. Either of these forms gives a one-shot run its input:

```bash
claude -p "your question"
echo "your question" | claude -p
```